To create a slash command with frontmatter and arguments for a Claude Code plugin, a developer can turn to command-development. For an autonomous agent built with AI-assisted generation, the matching skill is agent-development. Writing a skill that uses progressive disclosure and strong triggers is the topic of skill-development, while configuration kept in `.claude/plugin-name.local.md` files belongs to plugin-settings. All four skills ship in Anthropic's plugin-dev toolkit, found in the `claude-plugins-official` GitHub repository.